The network rule in the policy of the claude-quickstarts `openshell/` demo names the binary `/usr/local/bin/ant`. It covers `ant` and the processes that `ant` starts, which includes the agent's shell, a child of the worker. A command launched with `openshell sandbox exec` is not a child of the worker, so `curl` run that way gets `curl: (7) Failed to connect` even on one of the six allowed routes. Network policy in this NVIDIA OpenShell demo has to be tested through a session.